**Detecting when an eval comparison is no longer valid**

A round's score in eval hill-climbing for a Claude-powered app is compared with the baseline score of the unmodified app. That comparison breaks if the environment shifts in between, for example through a different lockfile or model id, and it stays broken whichever way the score moved. To catch this, the model id, disabled tools, local patches or stubs, lockfile hash and repo commit are saved with the baseline and rechecked ahead of every round's run. A mismatch calls for re-baselining. The saved record is the environment fingerprint.